A product manager's homemade digest script glues several executive emails together in whatever order they arrive, with nothing to mark where one ends. He wants a tidier way to lay them out for the AI.

The CEO summary action in the email-agent demo (anthropics/claude-agent-sdk-demos) offers a pattern. An action is a one-click chat operation with a TypeScript handler. This one sorts emails by `received_at`, newest first, gives each a "## Week N (date)" heading followed by subject and body, and separates them with `---`:

```typescript
emails.sort((a, b) => new Date(b.received_at).getTime() - new Date(a.received_at).getTime());

const emailContent = emails.map((e, idx) => {
  const date = new Date(e.received_at).toLocaleDateString();
  return `## Week ${emails.length - idx} (${date})\nSubject: ${e.subject}\n\n${e.body_text}`;
}).join("\n\n---\n\n");
```

The prompt then requests five sections: Key Strategic Initiatives, Important Decisions, Company Performance, Team Updates, and Action Items for Leadership.